An IT administrator at a logistics company hears that engineers can now install code that changes how Claude Code behaves. She wants to control where that code comes from and wonders whether she needs a new system to do it.

Her existing plugin controls already apply. The code in question is a mod, a small TypeScript function that Anthropic introduced on October 1, 2026, and mods ship inside plugins. Admins can allow or block plugin marketplaces, which governs the mods those plugins carry.

Where she makes the setting depends on the company's plan. On Team and Enterprise plans, an owner sets it in the admin console. On Claude API and third-party API plans, admins push managed settings to users' machines.